The owner of a small online shop needs short product videos, a batch of ad concepts, and a way to pull finished creatives onto his laptop. He asks which release of the QuickDesign command-line tool brought all of that. According to the @quickdesign/cli README roadmap, it was v0.2, which is marked complete and added four command groups. `video` covers Sora 2, Kling, Seedance 2.0 including reference-to-video, UGC, and upscale. `brand` offers a website scraper and Brand DNA extraction streamed over SSE. `ad-creator` makes a single-concept ad or an Advantage+ batch, which fans out 16 concepts. `design` lists, gets, deletes and downloads saved designs, talking directly to PostgREST, and it requires `QUICKDESIGN_SUPABASE_ANON_KEY`. To wait on a batch and download every completed concept, he runs:

```bash
quickdesign ad-creator batch-wait <batchId> -o ./ads
```